`claudeSecurityPredict` is the custom IAM role given to the service account that runs the Claude Security Plugin's GitHub Action on Google Cloud. It holds a single permission, `aiplatform.endpoints.predict`, and replaces `roles/aiplatform.user`, which can also run code in the project. Separately, the organization policy constraint `constraints/vertexai.allowedPartnerModelFeatures` must not allow `web_search` for the project.

```bash
gcloud iam roles create claudeSecurityPredict --project=PROJECT_ID \
  --title="Claude Security plugin" --permissions=aiplatform.endpoints.predict --stage=GA
gcloud projects add-iam-policy-binding PROJECT_ID \
  --member="serviceAccount:SERVICE_ACCOUNT_EMAIL" \
  --role="projects/PROJECT_ID/roles/claudeSecurityPredict"
```